Activity Feed entries of type `platform_telemetry_destination_created` and `platform_telemetry_destination_updated` began storing a reduced URL on December 16, 2026. In this feed, part of the Claude Platform Compliance API, each destination URL was recorded as its scheme, host, and port if there is one, for example `https://collector.example.com`. Nothing was rewritten retroactively, so activities recorded before the change keep the whole URL.